**Claude Opus 5.6 system prompt: where it applies and where it is printed**

The Claude Opus 5.6 system prompt is the set of instructions that the model runs with on claude.ai and in the Claude apps. Its text is public. Claude Platform publishes it in the release notes, in the system prompts area, at https://platform.claude.com/docs/en/release-notes/system-prompts/claude-opus-5-6. The final part of that address matches the model ID, `claude-opus-5-6`.